**Q: Reviewing a colleague's config change for self-hosted Claude Managed Agents. Along with the `wag` block, they added the OAuth token endpoint to `agent_identity.direct.audiences` "for completeness." Approve?**

Ask them to remove that entry. When you configure workload authorization grants (beta), every authorization server's token endpoint has to stay out of `agent_identity.direct.audiences`. The risk is that an MCP server could take an agent token and offer it at that endpoint as a grant, the signed JWT that your server normally trades there for an access token.

The token endpoint does belong elsewhere in the settings file: its host and port go under `mcp.allowed_hostnames`. The authorization server itself is listed under `agent_identity.wag.authorization_servers`.